When you ask Claude about an older conversation soon after moving your personal account into a Team or Enterprise workspace, it may come up short. Signing out, signing in again, and repeating the search is the fix if chats continue to seem absent. The gap arises because Claude rebuilds its search index on its first search of past chats in the new organization.